**`tool_use_id`, `content` and `is_error` in subagent replies**

`tool_use_id`, `content` and `is_error` are the fields that Anthropic's Python orchestration mode example for the Claude API fills in for each `tool_use` block that a subagent (a worker on one subtask) emits. `tool_use_id` takes `block.id`, which links the result to its call.

```python
tool_results.append(
    {
        "type": "tool_result",
        "tool_use_id": block.id,
        "content": output,
        "is_error": is_error,
    }
)
```

A tool name other than `bash` or `report_findings` yields "unknown tool: <name>" with `is_error` true. The collected list is sent as one user message, unless `report_findings` was among the calls.